Kenji, a student on his first internship, is asked to wire up a chat button in a Flutter app that uses the Zoom Video SDK. He can write the widget, but he is unsure what order things should happen in after someone taps it, and at what point the screen should change.

The video-sdk skill of the partner-built Zoom plugin, in Anthropic's knowledge-work-plugins repository, sets out a four-step usage pattern for the Flutter wrapper:

1. Resolve the helper or session object.
2. Invoke the async method.
3. Process the event callback and state transitions.
4. Update the UI or store from the event payload.

For Kenji's button, the first step means resolving the chat helper, one of the wrapper's domain helpers. Events arrive through `ZoomVideoSdkEventListener` with `EventType` constants. The screen update comes last, and its data comes from the event payload.